"AI-nization" is the name Rakuten gives to its project of remaking itself around AI. The effort is company-wide and aims to infuse AI into everything Rakuten does for three groups: customers, business partners, and employees. Anthropic described the term in its July 2026 customer article on how Rakuten builds agents with Claude Fable 5.